Third-party integrations are on the list of things that Anthropic's legacy zero data retention arrangement (Legacy ZDR) leaves uncovered. The category takes in data processed by third-party websites, tools, or other integrations used alongside the Claude API. Some of those services may have similar offerings of their own, so review the data handling practices of each service individually.